**I get that running my current Claude setup twice tells me how noisy my eval is. Is that all the baseline run buys me? It seems like a lot of spend for one number.**

It has two more uses. In a measured latency search (many changes to a Claude workload compared on an eval), the baseline run also feeds the pricing of the plan: once it has run, you price the baseline from its measured cost per request, whereas earlier prices are estimates from token counts in the logs or the code. It feeds the check of the eval itself as well, and that check comes before every search. So the one run supplies the noise figures, input to the prices, and input to the eval check.